**Design note: four configurations of a coding agent on Claude Managed Agents**

**Question.** Should a repository coding agent run Claude Opus 5.5 alone, or as an orchestrator that delegates work to lower-cost Claude Haiku 5.5 subagents?

**Evidence.** Anthropic ran 134 repository coding tasks, each graded pass or fail by tests hidden from the agent, with five attempts per task in each of three runs. The runs used the multiagent orchestration built into Claude Managed Agents, the `multiagent_20261001` type. One predefined agent served as the subagent, and inline agents and dynamic workflows were turned off. Effort is the setting that trades intelligence for cost within one model, and `medium` is Claude Opus 5.5's default.

| Configuration | Passed | Cost per attempt | Cost per passed attempt |
| --- | --- | --- | --- |
| Opus 5.5 alone, `medium` | 72.1% | $4.78 USD | $6.63 USD |
| Opus 5.5 `medium` with Haiku 5.5 `medium` subagents, no added prompt | 68.8% | $3.35 USD | $4.86 USD |
| Same, with a 113-word delegation system prompt | 67.9% | $3.27 USD | $4.81 USD |
| Opus 5.5 alone, `low` | 63.0% | $1.84 USD | $2.92 USD |

**Reading the table.** Relative to the first row, subagents with no added prompt cost 30% less and passed 3.3 percentage points fewer. Giving the orchestrator the delegation prompt made that 32% less and 4.2 points fewer. Dropping Claude Opus 5.5 to `low` saved 62% and lost 9.1 points. The highest pass rate sits in the first row and the cheapest passed attempt in the last.

**Limits.** These are token costs at list prices with 5-minute prompt caching. Session runtime is not included.